**Questions and answers: files and Inference hooks**

*What are Inference hooks checking, and are files included?*
For a Claude Enterprise organization, Inference hooks send selected items to an AI security server and wait for an allow or deny verdict before Claude processes them. The default covers prompts and tool calls. Checking uploaded files and their Microsoft Purview sensitivity labels (MIP labels) is a beta capability.

*My connection test returned a verdict. Is the server ready for files?*
The test can't tell you. **Test connection** sends a synthetic prompt and no file frame, the frame type used for file checks. You know that the server responded, but not that it inspects file frames or takes large request bodies.

*What happens to a file when the server is down or too slow?*
That depends on **Mode** under **Failure handling**. With **Block the request** the file is refused, and with **Allow the request** it proceeds.

*Does **Allow the request** guarantee that files go through?*
No. Certain failures can refuse a file whichever of the two settings is selected, even with file checks turned off.

*Does **Block the request** guarantee that no file passes unchecked?*
No. When Anthropic can't read whether the organization may use Inference hooks, the file proceeds unchecked under that setting, and the organization's size limit isn't applied.

*The test never reached my server. Where do I start?*
Read the result label. "URL rejected" calls for `https://` on port 443. "Private or internal IP" flags a private or internal address, an IPv6 address, or `localhost`. "Transport error" points to DNS, TLS, the connection, or a hostname resolving to a private address. For "Signing secret required", click **Generate secret** under **Request signing** and retest.